**Q: I'm on a train with patchy wifi and Claude Code says "Couldn't verify Remote Control eligibility". Did my account lose the feature?**

That message doesn't say your account is ineligible. It says the check couldn't be made. Remote Control, the Claude Code feature that lets you continue a local session from claude.ai/code or the Claude mobile app, depends on a feature-flag service to confirm whether it's enabled for your account. Here Claude Code failed to reach that service. The typical causes are being offline or a proxy blocking the request, and patchy wifi fits the first one. Try again once you have network access. For details on the failure, run this in your shell:

```bash
claude doctor
```